A developer who records screencasts of his terminal wants a quiet screen. Claude Code keeps showing a line about a company plugin when he starts a session, and another message below the spinner while Claude responds.

Both messages come from plugin relevance, which suggests uninstalled plugins from an organization's marketplace when the session matches. They are the session-start notification and the spinner tip, and two settings silence both of them. The first is `spinnerTipsEnabled` set to `false` by the user or the project:

```json
{ "spinnerTipsEnabled": false }
```

The second is a `spinnerTipsOverride` with `excludeDefault`, which replaces the built-in tips.

One suggestion survives either setting. The plugin is still pinned to the top of the Discover tab in `/plugin` when its signals match, so he will see it there if he opens that list.